**Q: Must `github.com` go on my allowlist so the agent can see the repo I attached? Same question for its memory store.**

Neither needs an entry. In Claude Managed Agents (beta), `allowed_hosts` (Java, PHP: `allowedHosts`; C#, Go: `AllowedHosts`) names the hosts that code in a cloud sandbox can reach under `limited` networking. Files, memory stores and GitHub repositories that you attach stay available to the agent regardless of what that list contains.

Adding a host merely to keep an attachment reachable is unnecessary, and it has a cost: access is granted by host rather than by operation, so a listed host also accepts uploads such as `git push` from the sandbox.